**Writing a runbook: what is the correct sequence?**

*I'm documenting for on-call staff how inputs reach a self-hosted sandbox in Claude Managed Agents. Please give me the steps in order.*

There are three, and each depends on the previous one:

1. Put file references, such as an S3 path or commit SHA, in the session's `metadata` field.
2. In the spawn script or `--on-work` handler that launches the sandbox, retrieve the session with `GET /v1/sessions/{session_id}` and read `metadata`. The claimed work item has the session ID but no metadata.
3. Stage the referenced files into the working directory before any tool runs.

Your runbook should also say that Anthropic doesn't mount files or GitHub repositories into self-hosted sandboxes, so step 3 always falls to your code. Managed Agents is a beta feature that uses the header `managed-agents-2026-04-01`.